**Are Claude's thinking titles covered by HIPAA readiness, and what does the API do if a HIPAA-enabled organization tries them?**

They aren't eligible for HIPAA readiness. Thinking titles are the beta Messages API feature that streams short status lines while Claude thinks, and it depends on the `thinking-display-titles-2026-12-01` header. In a HIPAA-enabled organization, any request carrying that header returns a 400 error.

The header itself triggers the rejection, so changing only the display value doesn't fix it. Two changes are needed: remove the header, and set `thinking.display` to something other than `"titles"`. Removing the header while keeping `"titles"` also fails, because `"titles"` without the beta header returns a 400 error too.